**Q: I keep seeing "AI Search & SERP" from Automations.app in the Claude marketplace. What is it, and is it one tool or several?**

It is one plugin that bundles 12 independent skills. AI Search & SERP by Automations.app is listed among the plugins on the Claude marketplace, and SERP stands for search engine results page. According to the listing, the skills cover observations of AI search answers and SERPs, query panels, citations, brand visibility, locale, volatility, competitor evidence, attribution and structured reporting. Among the skills it names are ai-answer-evidence-review, ai-brand-citation-visibility, ai-search-localized-observation, ai-search-query-panel, ai-search-referral-attribution and ai-search-surface-inventory.